**How to set up a PHP project for Claude Managed Agents**

This walkthrough takes an empty PHP project to the point where it has a Managed Agents environment, the resource that a session later points to through its `environmentID` argument.

**1. Install the packages.** The Anthropic PHP SDK is installed together with Guzzle in one Composer command:

```bash
composer require "anthropic-ai/sdk" "guzzlehttp/guzzle"
```

**2. Check the SDK version.** Typed parameter objects are built with static `::with()` calls, such as `BetaManagedAgentsAutoPolicy::with()`. Leaving out `type:` in these calls needs SDK 1.0.0 or later. Releases before 1.0.0 require a `type:` argument on most of them.

**3. Create the client.** With no arguments, the constructor finds credentials in the environment. It can use `ANTHROPIC_API_KEY`, `ANTHROPIC_AUTH_TOKEN`, or a profile made by `ant auth login`. For local development this is the preferred form, since no key is hardcoded.

```php
use Anthropic\Client;

$client = new Client();
```

**4. Create the environment.** The Managed Agents methods sit under `$client->beta`. This call makes a cloud environment with limited networking that allows package managers and MCP servers:

```php
$environment = $client->beta->environments->create(
    name: 'my-dev-env',
    config: ['type' => 'cloud', 'networking' => ['type' => 'limited', 'allow_package_managers' => true, 'allow_mcp_servers' => true]],
);
echo "Environment ID: {$environment->id}\n";
```

The printed ID starts with `env_`.

**5. Create an agent next.** An environment is not enough to start a session. A session also needs an existing agent, so `$client->beta->agents->create()` has to run before the first `$client->beta->sessions->create` call.